Dev built an inventory tool for his bike shop and exposed it as a remote MCP server on the public internet. He pastes stock lists into Claude each morning and wants Claude to reach the tool directly. A custom connector does this on Claude, Cowork and Claude Desktop:

1. Click "Add," hover over "Custom," then select "Web."
2. Enter a name. This is what users see in the connectors list.
3. Add the remote MCP server URL and click "Continue."
4. Review the authentication settings Claude detected, change them if the server needs something different, and click "Continue."
5. Set the Authentication option and, where they apply, the OAuth client and Request headers.
6. Click "Add," then follow the same connection process as for directory connectors.

On the Free plan, Dev is limited to one custom connector.